**Employee versus contractor thresholds in the claude-for-legal worker-classification skill**

The worker-classification skill in Anthropic's claude-for-legal repository uses different thresholds for its two main classification calls on a proposed engagement. Employee (W-2) is the call when facts support employment "under one or more applicable tests" for the relevant purposes. Independent Contractor (1099) is the call when facts support contractor status "under all applicable tests" for those purposes. A purpose here is a legal reason the classification is needed, such as federal payroll tax or state wage/hour law.